**Q: Stumped. The JWT's subject definitely matches my rule's `subject_prefix`, yet Anthropic rejects it. I also filled in `audience` as a fallback. Shouldn't one match be enough?**

Matchers on a Workload Identity Federation rule aren't fallbacks for each other. Every configured matcher must pass before Anthropic accepts the JWT, so a correct subject with a mismatched audience is rejected. Check that the token's audience equals your `audience` value exactly.

A rule offers four matchers in any combination: `subject_prefix`, an exact `audience`, a `claims` map of exact values, and a `condition` written in Common Expression Language (CEL). At least one of `subject_prefix`, `claims`, or `condition` must be set, which means you can't reduce the rule to `audience` by itself.